`ClaudeRunnerVersionDrift` is an info-severity sample Prometheus alert for Claude Code self-hosted environments (public beta on Team and Enterprise plans). It reports that runners, the processes executing cloud sessions on your hosts, are running mixed versions. The expression groups the runner info series by `version`, counts the groups, and fires when more than one has existed for 30 minutes.

```yaml
- alert: ClaudeRunnerVersionDrift
  expr: count(count by (version) (claude_code_self_hosted_runner_info)) > 1
  for: 30m
  labels: {severity: info}
  annotations:
    summary: "Runners are running mixed versions"
```

Like the other sample rules, it is a starting point to tune.